**Our Claude API requests already include `web_fetch_20260209`. If we add code execution to crunch the fetched pages, what new line item shows up?**

None for the code execution calls themselves. When a request includes `web_fetch_20260209` or `web_search_20260209`, or a later version of either tool, code execution tool calls carry no additional charge. What remains is the standard cost of input and output tokens.

The condition is about what each request contains, and the version matters: it has to be the `20260209` version or later. A request that uses code execution without one of these web tools is billed by execution time instead. If you choose web search over web fetch, the searches keep their own price of $10 USD per 1,000 on the Claude API.